**A discerning eye for any AI conversation**

Whatever the topic, it is wise to read an AI model's answers with discernment. A user can challenge a lopsided reply, request balance and nuance, ask for an honest discussion, personally inspect the links behind the evidence the AI gathers, and reword a question to come at it from another angle. Anthropic, the developer of Claude, introduces these as tips for political conversations and notes that their usefulness extends well past politics.